When an app built on Claude shows a generic "thinking..." message until the answer appears, the user cannot tell what the agent is doing. To replace that message with something specific, such as "Looking up project...", the app needs to learn which tool Claude chose while the response is still being written. The Messages API feature that makes this possible is streaming, which delivers the response in pieces instead of as one finished object, so the UI can change as soon as the tool is chosen.